**Why the first moments of a run go missing**

Malik's dashboard for a property-management firm shows a Claude assistant's progress live, but the opening steps of a job are sometimes absent. His code sends the task and only afterward begins listening.

That order is the cause. With a managed agent on Claude Platform, an agent loop run by Anthropic, the event stream only delivers events that occur after it opens. He should always open it before sending the kickoff message. In the Python SDK, where `client` is `anthropic.Anthropic()` and `session` is the run he already created:

```python
with client.beta.sessions.events.stream(session_id=session.id) as stream:
    client.beta.sessions.events.send(
        session_id=session.id,
        events=[
            {
                "type": "user.message",
                "content": [
                    {"type": "text", "text": "Sort this month's lease files."}
                ],
            }
        ],
    )
    for event in stream:
        print(event.type)
```

The send call sits inside the `with` block. Its parameter is the plural `events` and takes a list, even when Malik sends one message.